**Worked example: reading a Claude API memory version response**

Suppose you want to learn who changed a memory in a Claude API memory store (beta). Each change to a memory adds one version, and a version records that single change and its author. You call Retrieve a Memory Version with two path parameters, the store's `memory_store_id` (`memstore_...`) and the version's `memory_version_id` (`memver_...`). This sample 200 body shows the response shape with placeholder values:

```json
{
  "id": "id",
  "created_at": "2019-12-27T18:11:19.117Z",
  "memory_id": "memory_id",
  "memory_store_id": "memory_store_id",
  "operation": "created",
  "type": "memory_version",
  "content": "content",
  "content_sha256": "content_sha256",
  "content_size_bytes": 0,
  "created_by": {
    "session_id": "x",
    "type": "session_actor"
  },
  "path": "path",
  "redacted_at": "2019-12-27T18:11:19.117Z",
  "redacted_by": {
    "session_id": "x",
    "type": "session_actor"
  }
}
```

Begin with `type`, whose value `"memory_version"` labels this `BetaManagedAgentsMemoryVersion` object. The `memory_id` and `memory_store_id` fields tie the entry to its memory and its store. Next, `operation` names the kind of change, here `"created"`, and `created_at` supplies the timestamp.

Your question about authorship is answered by `created_by`. In this sample it is an actor object with a `type` of `"session_actor"` and a `session_id`. The `redacted_by` field takes the same form.

Because the values are placeholders, the sample fills in both `content` and `redacted_at`. A version that has really been redacted returns `null` for `content`, `path`, `content_size_bytes`, and `content_sha256`.